**Q: Our stack isn't Python. What does scaffolding a commerce agent look like for us?**

It's a port. Python projects import the `anthropics/commerce-agents` packages, but for any other language `/scaffold-commerce-agent` (commerce-builder plugin) has them ported module by module, keeping the names. The tools from `tools/registry.py` stay in the same order. Tests come along too: `test_prompt.py` and `test_gates.py` from the role's `core/tests/` (their fixtures are in the repo-root `conftest.py`), `commerce-common/tests/test_fencing.py`, and `FakeClient` from `commerce-common/commerce_common/testing.py`. One decision is left to the port, which is whether it emits `ui_partial` events. The relevant reference code is `parse_partial_json` in `streaming.py`.